**Our worker crashed before it read the response to an unlink request. Can the queue just redeliver the job?**

Yes, provided the request sends `connection_id`. In Linked billing (Claude Platform OAuth, beta), a request to `https://auth.claude.com/v1/oauth/revoke` that names a connection by `connection_id` is safe to repeat. The response field `revoked_connection_ids` lists the connections that this particular request ended, and it's empty when there were none to end.

An empty list usually has one of two causes: the connection had already ended, as it would have if your first attempt went through, or the ID was unknown. To confirm the outcome, check whether the customer is linked with `GET /v1/user_profiles/{id}` and read `connection_status.type`, where `disconnected` means the connections have ended.